# Which switch controls what in Claude Desktop's Code tab

Some Code tab controls sit in the app's own menus, and others are managed settings that an organization's administrator sets.

**Where do I turn Claude's use of the Browser pane on or off?**
Open **Settings > Code** or **Settings > Claude Code** and change **Let Claude use the built-in browser**.

**How do I decide whether cookies outlast a restart?**
Use **Keep cookies** in the Browser pane's **⋯** menu, which determines whether the Browser retains cookies once you quit Desktop. SSH sessions lose their cookies no matter which option is selected.

**How do I wipe what the Browser has stored?**
Choose **Clear browsing data** from that same **⋯** menu.

**Who can use auto mode, and who can disable it?**
Auto mode is the permission mode that drops routine prompts and has a background classifier check actions such as most shell commands and network requests. All users on the Anthropic API have it when they run a supported model: Claude Opus 4.6 or later, Sonnet 4.6 or later, Haiku 5.5, or a Fable model. An organization administrator can remove it with `disableAutoMode` in managed settings.

**Can an administrator stop scripts in remote HTML previews?**
Yes. With the managed setting `disableRemotePreviewScripts` at `true`, HTML previews in SSH and WSL sessions run no scripts in the Browser pane on Desktop v5.1231.0 or later, or in the **Files** pane on v7.37095.0 or later. Users keep access to external sites, and a file they export still executes its scripts when opened in a browser.